**Why did `ant beta:organization:users list --limit 10` stop at ten people? Our organization is bigger than that.**

On this command `--limit` caps the results, so ten is what you asked for. That behavior applies to five Admin API lists in Anthropic's `ant` CLI: members, invites, workspaces, workspace members and API keys.

```bash
ant beta:organization:users list --limit 10
ant beta:organization:api-keys list --limit 10
```

Both commands above return at most ten results. This is an exception within the CLI. On most `ant` list commands, `--limit` sets the page size and a separate flag, `--max-items`, caps how many results you get. If a script carries that habit over to these five organization lists, it will see a truncated list, so raise the `--limit` value to see more.